Sometimes a bid arrives that says it is from a supplier missing from the candidate list for the quote. Claude still reads it into a bid record rather than ignoring it, but the bid is flagged and carries a status showing that the supplier's approval is not confirmed. In the Claude for Manufacturing plugin's supplier-quote-request skill, that status is written `not_confirmed_approved`.